# Maintenance window plan: contingencies for a Docker Compose upgrade of self-hosted Claude Managed Agents

**Scope.** Move the stack from the old Compose directory to the new one. The script `keep-names.sh` records the database and volume names in `.env`, and `compose.config.yaml` holds the server settings.

## Contingency 1: Compose stops with `required variable CMA_PG_USER is missing a value`

The names were not recorded. Open a terminal set up as for the step "Prepare the new release". In the old directory, bring the old stack up, because the script reads its containers, and then record the names. Substitute the new directory's full path.

```bash
docker compose up -d
sh "<new-directory>/keep-names.sh" && cp .env "<new-directory>/"
```

If the script failed or did not run the first time, add:

```bash
cp compose.config.yaml "<new-directory>/"
```

Omitting that copy produces a server on default settings, with no warning. Each overwritten file then needs the new release's edits again. Resume at "Start the new release" from the old directory. That step stops the old stack first.

**Prohibited shortcut.** Nobody adds `CMA_PG_USER` or other names manually during the window, unless an error from `keep-names.sh` requests them, in which case they belong in the old `.env`. That variable alone, or an incorrect volume name, starts the stack with an empty database.

## Contingency 2: the log says `servers of another release are still running`

The migration, which is the schema change that precedes server startup, was refused and did not alter the database. Return to "Stop running work", repeat the upgrade from there and verify that every server stops. Allow 20 seconds if a server did not shut down cleanly, as it counts as running until that time passes.